# Annotated terminal session: two pods, one ping, two firewall rules

This session tests whether code in a sandbox pod of self-hosted Claude Managed Agents on Kubernetes can send pings. A sandbox pod is where a session's shell and file tools run.

**Finding targets.**

```bash
kubectl -n cma get pods -l anthropic.com/role=sandbox -o wide
```

The output shows each sandbox pod with its address. The test needs two running pods where no session has yet run a command. The operator has none, so she starts two sessions of an agent that has no tools, sends each one a message, and lists the pods again.

**Pinging.**

```bash
kubectl -n cma exec <first-pod-name> -c worker -- ping -c 2 -W 2 <second-pod-address>
```

Three outcomes are possible. `100% packet loss` shows that pings are blocked and ends the work. A reply shows that they need blocking on the nodes. An error of any other kind is no evidence either way: fix it and rerun. Here, the second pod replies.

**Checking interface names.** On a sandbox node, `ip link` shows pod interfaces whose names begin with `veth` and that have no `master`, so the rules below need no edit. A different prefix would replace `veth`. A `master`, such as `cni0` on k3s, would replace all of `veth+`.

**Dropping echo requests.**

```bash
iptables -w -t mangle -I PREROUTING 1 -i veth+ -p icmp --icmp-type echo-request -j DROP
ip6tables -w -t mangle -I PREROUTING 1 -i veth+ -p ipv6-icmp --icmpv6-type echo-request -j DROP
```

She runs the IPv4 rule and the IPv6 rule on every sandbox node and arranges for each node to run both at every boot.

**Confirming.** The same ping command now reports `100% packet loss`.